A model swap occupies a different place in Claude cost work depending on whether the app has an eval. Where an eval exists, it can reveal that a stronger model running at lower effort is the cheaper configuration, so the search over model and effort together (the model × effort walk) is scheduled early. Where no eval exists, the same swap is the riskiest change available and is left until every other lever has been worked.